**Our team keeps its dev tools in the Gemfile. My understanding is that I can set up the language server for Claude Code's ruby-lsp plugin through Bundler and skip the direct gem install. Correct?**

Yes. The README of the ruby-lsp plugin, the Ruby language server for Claude Code in Anthropic's claude-plugins-official repository, documents Bundler as an alternative install method with two steps. First, add this line to your Gemfile, which puts the gem in the development group:

```ruby
gem 'ruby-lsp', group: :development
```

Then run:

```bash
bundle install
```

The README labels the direct command, `gem install ruby-lsp`, as the recommended method, while the Bundler steps are listed right after it as the other way to install.